`logging.format` and `logging.level` determine how a self-hosted Claude Managed Agents server writes its log and how much it writes. `logging.format` (`CMA_LOGGING__FORMAT`) accepts `text`, the default, or `json`. `logging.level` (`CMA_LOGGING__LEVEL`) is the lowest level that gets logged; it accepts `debug`, `info`, `warn`, and `error`, and defaults to `info`.

```yaml
logging:
  format: json
  level: warn
```